**How do I authenticate a curl request for a Bedrock session thread?**

*I've written plenty of curl calls, but how do credentials work when I fetch a Managed Agents thread through Bedrock? Do I just drop a key in a header?*

Anthropic's example signs the request with AWS Signature Version 4 and AWS credentials. For the Get Session Thread (Amazon Bedrock) endpoint in the Claude API's beta Managed Agents interface, the call is:

```bash
curl https://bedrock.$AWS_REGION.amazonaws.com/anthropic/v1/sessions/$SESSION_ID/threads/$THREAD_ID \
    -H 'anthropic-version: 2026-10-21' \
    -H 'anthropic-beta: managed-agents-2026-04-01' \
    --aws-sigv4 "aws:amz:$AWS_REGION:bedrock" \
    --user "$AWS_ACCESS_KEY_ID:$AWS_SECRET_ACCESS_KEY" \
    -H "x-amz-security-token: $AWS_SESSION_TOKEN"
```

The `--aws-sigv4` option carries the region and `bedrock`, `--user` passes the access key ID and secret access key joined by a colon, and the `x-amz-security-token` header carries the session token.